A cinema chain has collected several links between Claude and its showtime systems, set up at different times, and the infrastructure manager wants a single sheet saying what to do with each.

Each link is an MCP tunnel in Claude Enterprise, and the action depends on what it runs now:

* **Release 3.0.0 or later**, including one that was upgraded from alpha: do the regular upgrade to a new release.
* **A `3.0.0-alpha` release of the Helm chart**: follow the upgrade for an alpha release.
* **Helm chart 2 or earlier, or the research preview's Docker Compose file**: replace the tunnel, since it can't be upgraded in place.

The manager finds each starting point on the tunnel's page in **Organization settings > Tunnels**. Sorting matters because the wrong steps can cut a tunnel off. For the alpha, upgraded-from-alpha and replacement cases, the research preview checks are read first.